An estimator at a make-to-order machine shop wants quotes based on both planned process steps and the hours really booked. She asks whether that means adding a new shared identifier to the plant's merged data.

It doesn't. In Anthropic's Claude for Manufacturing plugin, the `quote-build` skill derives machine hours from two inputs: routings and operation actuals. The data-consolidate skill builds its dataset on six join keys (part number, production work order number, sales order number, lot or batch number, asset ID, and supplier ID or vendor number), and neither input needs a seventh. A routing joins on part. An actuals row joins on production work order and part.

Work center is the exception she might mistake for a key. It is carried as a pair like a key, but it is mapped rather than joined.